At a regional internet provider, customers read a short code over the phone so an agent can see the page they are on. Aisha writes the internal help articles, and she wants a cheat sheet covering every way that code can go wrong.

That short code is the PIN of a Zoom Cobrowse SDK session. The zoom-cobrowse-sdk skill, found in the partner-built Zoom plugin in Anthropic's knowledge-work-plugins repository on GitHub, lists four PIN errors for the SDK. Error 1006 is `SESSION_JOIN_PIN_NOT_FOUND`. Error 1008 is `SESSION_PIN_INVALID_FORMAT`. Error 1009 is `SESSION_START_PIN_REQUIRED`, and error 1010 is `SESSION_START_PIN_CONFLICT`.

The names help Aisha arrange her sheet: 1006 carries `JOIN`, 1009 and 1010 carry `START`, and 1008 refers to the PIN's format. The skill keeps these four apart from its session errors and links each one to its own entry in `troubleshooting/error-codes.md`.